The on-call runbook at an online chess academy says to ignore denied AWS KMS calls by eye whenever they "look like the Claude ones." A site reliability engineer wants an exact rule in place of that guesswork.

On Claude Platform and Claude Enterprise, each check Anthropic runs on a customer-managed encryption key (CMEK) adds four expected access-denied errors to CloudTrail. An event belongs to that group only when all three fields match together:

| CloudTrail field | Value |
| --- | --- |
| `userIdentity.accountId` | `915198916910` |
| `requestParameters.encryptionContext.associatedData` | `Y21lay12YWxpZGF0aW9u` |
| `resources.ARN` | `arn:aws:kms:<REGION>:<AWS_ACCOUNT_ID>:key/<KEY_ID>` |

The engineer fills the ARN's placeholders with the academy's region, AWS account ID and key ID. The `associatedData` match can't stand alone, since any caller is able to set that value.